**Sharing a customized /competitive-brief skill**

A customized `/competitive-brief` skill in Claude Cowork, adapted from the version in the Product Management plugin, carries your competitor set, your matrix taxonomy and your scoring language. It can be shared with teammates. PMs, marketers and sellers then read the market against the same grid, and the "where are we exposed" conversation starts from one source of truth.